Listing, searching, creating and updating accounts each have a named tool in one Claude marketplace accounting plugin, and a fifth tool name refers to a bulk upsert (update or insert) of the chart of accounts. Two other tool names refer to the organization and to the caller's context:

```
get_organization
get_my_context
list_accounts
search_accounts
create_account
update_account
bulk_upsert_chart_of_accounts
```

These seven names open the tool list on the marketplace page for Jaz Accounting.